**Q: What connection string does Claude apps gateway use to reach RDS, and what's that `sslmode` bit at the end for?**

In the AWS example, you wait until the RDS instance is available, read its private endpoint, and build the URL from the generated master password in `PGPASS`:

```bash
DB_HOST="$(aws rds describe-db-instances --db-instance-identifier claude-gateway-db \
  --query 'DBInstances[0].Endpoint.Address' --output text)"
GATEWAY_POSTGRES_URL="postgres://gateway:${PGPASS}@${DB_HOST}:5432/claude_gateway?sslmode=verify-full"
```

The user is `gateway`, the port is 5432 and the database is `claude_gateway`. Setting `sslmode=verify-full` does two jobs: Claude apps gateway encrypts its connection to Postgres, and it checks both the certificate chain and the hostname of the RDS server certificate. The URL is what `store.postgres_url` in `gateway.yaml` points to.